A developer writing code validation logic for an electronic health record system keeps leaving the terminal to check whether test codes are real and billable. She works in Claude Code, where the ICD-10 integration installs through a plugin. First she adds the marketplace, then she installs the plugin:

```
/plugin marketplace add anthropics/healthcare
/plugin install healthcare@healthcare
```

Next she restarts Claude Code. To verify the setup, she runs the following command and checks that the ICD10 Codes server is connected:

```
/mcp
```

The integration provides access to the 2026 ICD-10-CM diagnosis codes and ICD-10-PCS procedure codes, so she can then ask Claude Code to validate a code such as E11.65 or 0DTJ4ZZ while she works.